`tool_result` screenshots and zoom images for the Claude API's computer use and browser use toolsets have to be sized by your application. Before returning one, reduce it so that it fits the model's image limits, since an oversized one is rejected with a validation error. Claude's coordinates then describe positions in the smaller image you supplied. Scale them back up to the screen's dimensions before you act on them.